Time to first byte can be longer on a Claude Messages API request that the first model declines and a second model answers. If the refusal happened before any output was produced, the measured wait covers the attempt that was declined as well. Developers who track this metric on requests carrying the `fallbacks` field should expect the added delay. It is the latency consideration of server-side fallback, a beta feature.